While debugging a call that the Claude API rejects as a bad request, a TypeScript developer wants two things: to recognize that category of failure and to see the explanation. Printing `error.message` supplies the explanation. Recognizing the category is done with `instanceof` against the SDK's dedicated class, `Anthropic.BadRequestError`, tested before the more general `Anthropic.APIError` that it extends.

```typescript
function onError(error: unknown) {
  if (error instanceof Anthropic.BadRequestError) {
    console.error("Request was rejected:", error.message);
  } else if (error instanceof Anthropic.APIError) {
    console.error(`API error ${error.status}:`, error.message);
  }
}
```